**The MCP Server Cards migration path**

The migration path for MCP Server Cards, metadata documents that describe remote Model Context Protocol (MCP) servers before connection, has three phases in SEP-2127 (created 2026-01-21, Final, kept as a historical record).

1. Phase 1 (optional): servers can begin exposing cards without requiring client support.
2. Phase 2 (recommended): clients can fetch cards for enhanced discovery and pre-connection validation.
3. Phase 3 (future): the ecosystem can develop tooling around cards for registries, security scanning, and automated discovery.